**Q: The reply is a single letter, so why would anyone give `claude-opus-5-6` a 1024-token limit? One token seems plenty.**

A: Thinking tokens count toward `max_tokens` in the Claude Messages API, and `claude-opus-5-6` has thinking on by default. It also rejects prefills (a final `assistant` message to continue), so the system prompt does the shaping: Claude works the answer out in its thinking and replies with just the letter as plain text. The limit needs room for that thinking, hence `1024` rather than `1`. In Python:

```python
message = anthropic.Anthropic().messages.create(
    model="claude-opus-5-6",
    max_tokens=1024,
    system="Answer with only the letter of the correct option. Work it out in your thinking first. The reply is plain text with no Markdown and holds nothing but the answer.",
    messages=[
        {
            "role": "user",
            "content": "What is Latin for ant? (A) Apoidea, (B) Rhopalocera, (C) Formicidae",
        }
    ],
)
```

Java and PHP spell the limit `maxTokens`; C# and Go use `MaxTokens`.